**If I write a plugin entry straight into a Claude Code settings file and give it a `headersHelper`, which approval rules apply: the settings file's or the plugin's?**

Both. An inline plugin entry is one declared in a settings file, and its `headersHelper` prints the HTTP headers for its archive download. Claude Code first requires the same folder trust or settings approval as for a marketplace-level command in that file. In a project's `.claude/settings.json`, for example, the user must accept the workspace trust dialog for that folder itself.

Each install or update also follows the usual acceptance rules for an entry's command. From the plugin's view in `/plugin` or with `claude plugin install`, the user sees the command and archive URL and must accept. In an `--add-dir` directory's settings, the command is ignored.